Trace logs from a recipe-sharing app's review agent tell an odd story. Since the switch to Claude Opus 4.8, the agent opens as many files and follows as many call paths as it ever did. Its final reports are shorter, though, and what vanished is mostly minor: an ingredient list that sorts wrongly, a stale thumbnail. Developers also dismiss fewer of its comments as false alarms.

This pattern points to a review prompt that sets too cautious a bar, with phrases such as "don't nitpick." Under such a prompt, Claude Opus 4.8 can dig just as deep yet turn fewer investigations into reported findings, lower-severity bugs most of all. Precision, the share of reports that are real, typically goes up. Measured recall, the share of real bugs reported, can go down even though the model's underlying ability to find bugs has improved.